**Seeing downloads of skill content through the Skills API**

Downloading a skill version's content through the Skills API produces an entry in the Claude Compliance API activity feed. That entry tells you which skill was involved, by its tagged ID in `skill_id`, and which version was downloaded, in `version`. To list these downloads, filter the feed on the activity type `platform_skill_version_content_downloaded`:

```
GET /v1/compliance/activities?activity_types[]=platform_skill_version_content_downloaded
```